**Q: New Claude Enterprise admin here. Where do I pick which models our analysts get?**

Open Organization settings > Roles, select the analysts' role, and go to its Models tab. That tab holds five controls for the role:

- which models members can access
- an optional cap on effort level (how much thinking Claude applies to a response), set per model
- an optional default model for the role
- the default effort level
- the "Always start with the default model and effort level" switch

Configuration that applies to the entire organization lives elsewhere, under Organization settings > Models. A role can only grant models that are enabled at that org level, so check there if a model you want isn't available.